**Duplicate allowlist headers on a request to Claude**

A proxy set to append headers can leave the same allowlist header name on one request twice. Under Tenant Restrictions (Enterprise plans and Console organizations), that request to Claude fails with a 400 status, and switching the proxy to overwrite each header resolves the problem. The message that identifies this case is "Multiple anthropic-allowed-org-ids headers".